Three exceptions to SemVer (Semantic Versioning) exist in the Anthropic Python SDK, the `anthropic` package for the Claude API. Each is a backward-incompatible change that may be released as a minor version:

1. A change that affects only static types and does not break runtime behavior.
2. A change to library internals that are technically public but not intended or documented for external use.
3. A change that is not expected to impact the vast majority of users in practice.

Otherwise the package generally follows SemVer conventions.